A study companion for literature students answers questions about novels and backs each answer with quotations. Now and then a quotation is slightly off. The developer wants to catch these, yet knows that having a second model review every reply would multiply the cost of each answer.

For a Claude Managed Agents (beta) agent that answers one question at a time, a check in the developer's own code that calls no model is fine. Confirming that each cited quote appears word for word in the novel is such a check, and plain Python handles it:

```python
def missing_quotes(quotes, novel_text):
    return [q for q in quotes if q not in novel_text]
```

When the list comes back non-empty, the app may send the failing answer back to the same session for correction, a few times at most. Opening another session or making a separate model call to grade the answer is the pattern to avoid.